**Q: Competitor Shop Tracker for Etsy: does it connect to some outside service? Which one?**

It does. The Competitor Shop Tracker for Etsy plugin, found in the Claude marketplace, includes a connector named Makebox, and that connector connects to `mcp.makebox.ai`. Makebox is the only connector that the plugin's listing shows under "What's included". The other items there are six skills, each a named task such as `compare-prices` for comparing a seller's price with top Etsy listings or `follow-competitor-shops` for saving shops to follow. If you are noting which address the plugin's connector uses, the one to write down is `mcp.makebox.ai`.